**What a Claude Enterprise group does**

A group on a Claude Enterprise plan is a logical collection of members, such as a team or a department. Groups serve three purposes. First, a group can carry a spend limit, so all of its members share a per-user limit, and it can optionally have one shared monthly budget. Second, group memberships and custom roles can control member access. Third, members can share a project, skill, or plugin with a group, which makes it available to everyone in that group, with access following membership as it changes.